**A departing employee may still hold a working secret (Claude Enterprise)**

Suppose an administrator leaves a Claude Enterprise (claude.ai) organization with a copy of a secret that they generated for an integration. That copy remains usable by whoever holds it, even though the person's own access has ended. The remedy is to issue new credentials first, point the integrations at them next, and remove the originals last. This routine applies whenever the person being offboarded was the creator of any Admin API keys.